A source in the Claude Tag API (beta, Claude Enterprise organizations only) is an object that says which level a setting's value comes from. It has a `type`, and some types add an ID field:

```json
{"type": "slack_workspace", "slack_workspace_id": "slws_011CZkZnWa7xPc3uJfZe5LgT"}
```

Where a type has an ID field, the field is never `null`. Two types have none: `slack_default`, meaning the organization's Slack defaults, and `default`, meaning the built-in default.